**Hermoso Ad Research: what the plugin covers**

Hermoso Ad Research is a plugin listed in the Claude marketplace. Its purpose is to research the ads and posts that are already working in any market. The plugin is read-only, and using it requires a Hermoso account, which is free to start.

Its research draws on two kinds of material: paid advertising and organic content. Organic content means ordinary posts, as distinct from paid ad placements.

*Paid advertising.* Given a brand, Hermoso Ad Research can find that brand's competitors. It can then read the ads those competitors are running, as they appear in three ad libraries, the collections of ads kept by advertising platforms. The three libraries belong to Meta, Google and LinkedIn.

*Organic content.* For posts that are not ads, the plugin searches five platforms: TikTok, Instagram, YouTube, Reddit and Threads.

The two lists name different sources, and it helps to keep them apart. LinkedIn is listed among the ad libraries, while Reddit and TikTok are listed among the platforms for organic search. A question about a competitor's running LinkedIn ads therefore belongs to the ad library side of the plugin, and a question about what people are posting on Reddit or Threads belongs to the organic side. Together the listing names three ad libraries and five organic platforms.